The `agent` object in the response to a Claude Managed Agents session create request (beta) shows the configuration that the session actually runs with. When the request used `agent_with_overrides` to change settings for that session, the object reflects those changes already applied. Its `id` and `version` continue to name the base agent and version underneath, which makes the session traceable to its origin.